Max output for Claude Opus 5.6 is 128K tokens, the limit on the synchronous Messages API. A larger ceiling of 300k output tokens exists on the Message Batches API through the `output-300k-2026-03-24` beta header, but Claude Opus 5.6 is not among the models listed for it. The header covers Claude Opus 5.5, Opus 5, Opus 4.8, Opus 4.7 and Opus 4.6, Claude Sonnet 5.5, Sonnet 5 and Sonnet 4.6, and Claude Haiku 5.5.